Some rows in the results table for a crossword hint app's Claude API tuning rest on plenty of runs, others on very few, and the developer has been marking the weak ones with a homemade asterisk. A measured latency search, which compares many speed changes on an eval, uses two separate labels for this. A full pass is one run of a set of configurations (combinations of model, effort and thinking) over the whole eval, less any tasks set aside. Each chosen result, meaning a setup put forward to the user, is meant to have three full passes, and a result with fewer is reported as "provisional". Other configurations may stay at one pass, and those are marked "indicative". A recommended setup with two passes is therefore provisional, while an unchosen configuration measured once is indicative.